# Questions and answers about `/status-report` in the Operations plugin

**Where does the command run?**
`/status-report` belongs to Anthropic's Operations plugin. The plugin's primary target is Cowork, Anthropic's agentic desktop application, and it works in Claude Code as well.

**How is the plugin installed?**
Two commands are needed, run in this order:

```bash
claude plugin marketplace add anthropics/knowledge-work-plugins
claude plugin install operations@knowledge-work-plugins
```

**Where are risk severity levels defined?**
The status-report skill refers to another skill for this. Risk matrix frameworks and severity definitions are found in the risk-assessment skill.

**What does the skill say about reporting bad news?**
One of its three tips is "Be honest about risks." The reason it gives is about trust: raising issues early builds it, and surprises erode it.

**Can blockers raised in team conversations end up in the report?**
They can if a chat connector, meaning a link between Claude and the team's chat tool, is connected. In that case the skill tells Claude to scan recent team discussions for decisions and blockers to include.

**Does Claude post the report by itself?**
The skill's instruction is to offer. With chat connected, Claude is told to offer to post the finished report to a channel.

**What does a calendar connector add?**
When a calendar is connected, the skill directs Claude to reference key meetings and decisions from the reporting period, which is the week, month or quarter that the report covers.